A rotation student came back from a conference certain he had found his thesis topic, and he has stopped considering anything else. Two principles in the Intuition Pumps skill, from Anthropic's bio-research plugin, speak to his position. "Reversal of Polarity" says to treat research ideas with skepticism, not reverence, and to "Look for flaws before falling in love." "Comparison Shopping" says to develop multiple ideas in parallel, on the grounds that the act of comparison improves decision-making. The skill also names the matching trap, Jumping on the First Idea, and warns that confirmation bias sets in quickly. Its self-check asks whether the user has critically evaluated at least 3-5 alternative approaches, so the student would draft those rivals and search his favorite for faults.